An on-call runbook for a parking-garage support bot has a blank entry: "400 error right after a model change: likely cause?" The engineer's first guess is that Claude Haiku 5.5 choked on reasoning left by Claude Sonnet 5.5.

That guess can be ruled out. Under preserved thinking, two kinds of mismatch have different results. Claude Haiku 5.5 can't read Claude Sonnet 5.5's thinking blocks, the reasoning sent back from earlier turns, but a block that the new model can't use never causes an error. The API drops it for that single request.

A prefix mismatch is different. When the `system` prompt, `tools` or an earlier message changes, a block fails the prefix check, and the request can get a 400 error. The runbook should point there, and also at the thinking setting: a thinking type that the new model doesn't accept causes a 400 error too.